# Questions about authorization controls across MCP Inspector clients

**What is step-up, and how do I approve it in the web client?**
Step-up is the re-authorization that the MCP Inspector performs when a request needs scopes missing from the current token. The web client opens an **Additional permissions required** dialog showing the scopes, and **Authorize** confirms it.

**Is the banner the same thing?**
No. **Re-authentication required** is the banner for re-authorization, which follows an expired or revoked token.

**Can the web client show me the `403` as an error?**
Yes. Every server has an **Insufficient-scope response** setting that can disable step-up, after which the `403` surfaces as an error.

**How does the CLI ask?**
It prints `Proceed with step-up authorization? [y/N]` on stderr. Typing `y` proceeds. `N` declines, and so does EOF without an answer. A piped reply like `echo y | ...` counts when it is newline-terminated or stdin closes. If stdin is not a TTY and stays silent for 5 seconds, the CLI fails with `auth_required`, which is separate from declining.

**Why did step-up happen without any question?**
The server probably uses enterprise-managed authorization, in which sign-in goes through an enterprise identity provider. Step-up in that mode re-mints silently and shows no prompt.

**Where is the DPoP switch in each client?**
DPoP requests sender-constrained tokens (RFC 9449) under MCP's experimental DPoP extension. It starts off and applies per server. The CLI flag is `--dpop`, and mcpdo uses `mcpdo connect --dpop`. In the TUI, the key is **X** on the Auth tab. The web option, **Use DPoP (sender-constrained tokens)**, is in Server Settings → OAuth Settings. In the catalog file, write `"oauth": { "dpop": true }`.